**One object for chunks, errors and the end of a Claude stream**

A background job that streams from the Claude API asynchronously may want its per-chunk logic and its end-of-stream logic side by side. The Anthropic Java SDK allows that with two overridden methods. One fires for every chunk. The other handles completion and carries an `Optional<Throwable>`, so `isPresent()` separates a failure from a clean finish. They are `onNext` and `onComplete`, and the type that holds them is `AsyncStreamResponse.Handler`.

```java
client.async().messages().createStreaming(params) // params: MessageCreateParams
    .subscribe(new AsyncStreamResponse.Handler<>() {
        @Override
        public void onNext(RawMessageStreamEvent chunk) { IO.println(chunk); }

        @Override
        public void onComplete(Optional<Throwable> error) {
            if (error.isPresent()) {
                throw new RuntimeException(error.get());
            } else {
                IO.println("No more chunks!");
            }
        }
    });
```